SEP-2127, titled "MCP Server Cards", is a Model Context Protocol specification proposal filed as pull request 2127 in modelcontextprotocol/modelcontextprotocol. The Server Card Working Group charter dated 2026-03-26 listed it with Draft status, a target date of end of March, and @dsp-ant as champion. A second work item in that charter, a reference implementation in Tier-1 SDKs, was targeted for end of April with its champion marked TBD.